# Audience, tenant and issuer

Workload authorization grants (WAG), a beta part of Claude Managed Agents, involve three named parties. The *issuer* is a URL that identifies your organization in each grant Anthropic signs. The *audience* is the authorization server that receives the grant. The *tenant* is your account on that authorization server.

The issuer alone cannot tell two of your accounts apart, because it is identical for all of them. The optional `aud_tenant` field of a `wag` credential, short for "audience tenant," fills that gap by naming the account for which the token should be issued. Its value may run to 256 characters of printable ASCII and may contain no spaces.

Consider an issue tracker where a company holds `acme-prod` and `acme-sandbox` behind a single MCP server URL. Since a session uses just one credential for each server URL, it can't use both accounts at once. The company creates two credentials, places each in a different vault, gives each its own `aud_tenant`, and has every session reference only the vault of the intended account.

The `wag` type brings no special handling for overlapping credentials. Duplicates inside one vault, and matches spread over several vaults, are governed by the rules that apply to every other MCP credential.

The URL that both credentials name, `mcp_server_url`, has constraints of its own. It is an `https` URL of up to 2,047 characters on the default port. Its hostname must be public, written in ASCII and free of a trailing dot, and the URL can't embed a username or password. An MCP tunnel is not a permitted target.